A travel-planning app needs its agent to look up current events in a destination city and to call the company's booking tools. The developer runs the agent on Amazon Bedrock and finds that the built-in web search is not offered there. He starts sketching a scraper of his own.

For Claude Managed Agents on Amazon Bedrock (beta), agents receive their MCP tools from Amazon Bedrock AgentCore Gateway. Among those tools is AWS's Web Search Tool, which covers the lookup he was about to build. On Bedrock an MCP server is an AgentCore Gateway, and it is named by its ARN where the Claude API would use a URL.

Access to the gateway's tools depends on two things: the IAM role that the session runs as, and the gateway's own authorization. If a tool is out of reach, both are worth checking.